A weather assistant built on Claude Sonnet 5 runs with thinking off and is supposed to look up conditions through its tools. Without thinking, the model is less inclined to call them, so the system prompt should carry a direct nudge toward tool use. The same technique applies to any tool that gets too little use, web search tools included: tell Claude Sonnet 5 in plain terms why it should use the tool, when, and how.